# Claude through cloud providers: operator and billing

Many organizations already hold an account with AWS, Google Cloud or Microsoft Azure. Claude can be used on those clouds, which lets a team keep the account and billing it has. Four offerings exist, spread over three providers.

## Two offerings on AWS

AWS customers have two options with different operators. In Amazon Bedrock, the operator is AWS, and the offering sits inside the AWS security boundary. In Claude Platform on AWS, the operator is Anthropic, and charges arrive through AWS Marketplace. A sentence such as "we use Claude on AWS" is therefore ambiguous: it leaves open whether AWS or Anthropic runs the offering.

## One offering on Google Cloud

Claude Models on Google Cloud has two possible operators, Anthropic or Google. Billing goes through Google Cloud.

## One offering on Azure

Microsoft Foundry serves Claude through Azure-native endpoints. Its billing channel is the Azure Marketplace.

## Reading the four from the other direction

Starting from a requirement leads back to a name:

- If AWS should be the operator, the offering is Amazon Bedrock.
- If Anthropic should be the operator and the bill should come through AWS Marketplace, it is Claude Platform on AWS.
- If the bill should come through Google Cloud, it is Claude Models on Google Cloud.
- If the endpoints should be Azure-native, it is Microsoft Foundry.